**Interpreting `NOT WIRED` and exit code 1**

`NOT WIRED` is printed, with exit code 1, when the self-test of the Python script `drop_block_probe.py` edits a conversation on purpose and the Claude API drops no `thinking` block. The preserved-thinking check, which should have caught the edit, did not run for that request. Candidates to examine:

- a wrong model id
- a platform without the controls
- a missing header
- a misspelled field
- a gateway or proxy that drops the `anthropic-beta` header or the `block_binding` field

Any number collected before this is fixed would be meaningless.